# Troubleshooting: `claude mcp list` does not show `✔ Connected`

**Context.** In Claude Code, `claude mcp list` prints each configured Model Context Protocol (MCP) server with a status indicator. A working server shows `✔ Connected`. The entries below cover several other things you might see.

**Symptom: `✘ Failed to connect`**
The server didn't respond to Claude Code.

**Symptom: `✘ Connection error`**
The connection attempt threw an error. This is a separate status from `✘ Failed to connect`, which reports a missing response.

**Symptom: `! Connected · tools fetch failed`**
The connection succeeded, but the server couldn't list its tools. The error detail is available through `claude mcp get <name>`. For a server registered as `claude-code-docs`, run:

```bash
claude mcp get claude-code-docs
```

**Symptom: `! Needs authentication`**
Claude Code can reach the server, and the missing piece is a credential. The server needs either a browser sign-in or a token passed with `--header`.

**Symptom: the symbols look different on Windows**
A status may begin with `√` or `×` where `✔` or `✘` was expected. This comes from the terminal. Some legacy Windows consoles, the default console on Windows 10 among them, lack support for those Unicode glyphs and substitute other characters. Read `√` as `✔` and `×` as `✘`. A server marked `√ Connected` on such a console is ready to use.